On a Friday afternoon, a principal investigator learns that her team enrolled someone without a signed consent form. She needs to know whom to tell and how fast.

The reporting rules that Anthropic's clinical-trial-protocol skill (anthropics/healthcare repository) writes into Section 10.10 set out the timing. All protocol deviations, meaning departures from the protocol or good clinical practice, are reported to the sponsor. Major ones go immediately, within 24 hours, while minor ones go through routine reporting with data transmission. Major deviations are also reported to the institutional review board (IRB) per the IRB's requirements, typically within 5-10 days. The site maintains a deviation log.

Failure to obtain informed consent is one of the skill's examples of a major deviation. Under this wording she notifies the sponsor within 24 hours, reports to the IRB on its schedule, and records the event in the log.